**Closing section of a preserved-thinking report: summary or something else?** *Three of my fixes for Claude Mythos 5.1 change behavior and we have no test suite for them.*

The last section is "Next step / approvals needed", and it names one of three things: a measurement budget, an eval prerequisite, or "no changes recommended". Yours is an eval prerequisite, because behavior-affecting fixes to how you send history to the Claude API are waiting on an eval.

A minimal one takes a frozen set of 20-30 real conversations, a cheap per-conversation judgment such as golden outputs or a short rubric, and a runner that reports pass rate beside the share of conversations whose thinking broke. "No changes recommended" is a successful outcome when the slice replayed thinking on most turns and nothing was dropped.